**Q: Small Python app, no infrastructure tooling yet. Should I learn Terraform just to manage my Claude Managed Agents resources?**

There's no need. For a project that doesn't already use Terraform, the recommended way to manage Claude Managed Agents resources is `ant apply`, a command of the Anthropic CLI (`ant`). That describes your app, so start there. The Anthropic Terraform provider, `anthropics/anthropic`, is the option to look at when a project already runs Terraform. It is in beta and can make breaking changes, and adopting it means using Terraform 1.11 or later, pinning the provider version in the root module and committing `.terraform.lock.hcl`.